**`data` and `next_page` in the List Telemetry Destinations response**

`data` and `next_page` are the two top-level fields returned by `GET /v1/organizations/telemetry_destinations`, the beta Claude API endpoint that lists an organization's telemetry destinations. `data` is an array of BetaTelemetryDestination objects holding the destinations on the current page, newest first. `next_page` is the cursor for the following page. It is a string when another page exists and null on the last page.